`setOrganizationSettings` is the mutation in the TRES MCP GraphQL API that writes organization-wide settings for TRES Finance. It follows patch semantics, meaning that only the fields included in the call are changed and every other setting stays as it was. Calling `introspect("setOrganizationSettings")` through the MCP `introspect` tool lists all of its mutable fields with their types and descriptions. This example sets the cost basis strategy to FIFO and returns the stored value:

```graphql
mutation {
  setOrganizationSettings(
    costBasisStrategy: FIFO
  ) {
    organizationSettings {
      costBasisStrategy
    }
  }
}
```